**Which context management strategies the Terraform provider reports**

Three context management strategies appear for every model listed by the Anthropic Terraform provider (`anthropics/anthropic`): `compact_20260112`, `clear_tool_uses_20250919` and `clear_thinking_20251015`. Next to them sits a read-only Boolean, `supported`, that states whether the model supports context management as a capability. A configuration finds all four in the `anthropic_models` data source, grouped in the object `items.capabilities.context_management`.

```
items.capabilities.context_management.supported
items.capabilities.context_management.compact_20260112
items.capabilities.context_management.clear_tool_uses_20250919
items.capabilities.context_management.clear_thinking_20251015
```